"The API will surely reject a list that cuts off our stores," says a developer at a bookstore chain, proposing to skip validation in the script that edits which networks can reach Claude.

The safety check in the Claude Admin API's IP allowlist feature (beta) is much narrower. On a write to `/v1/organizations/ip_allowlist`, the API checks only that the new list keeps the address that the request comes from. A list that keeps the script's server and omits every store passes that check, and the stores' ranges are removed. The check also runs only while the allowlist is on; while it is off, the API doesn't make it.

Where the script runs matters too. With the allowlist on, it must send requests from a listed address. IPv4 and IPv6 each need their own range, so an IPv4 entry doesn't cover the server's IPv6 address.